**Our team runs Claude Code through Bedrock, and a coworker told me auto mode isn't offered there. Is that still right?**

That information predates Claude Code 2.1.158, released on May 30, 2026. That version made auto mode available on Bedrock, Vertex, and Foundry. Two conditions came with it. The models it named were Opus 4.7 and Opus 4.8, and the feature was opt-in on those platforms, so you had to turn it on with the environment variable `CLAUDE_CODE_ENABLE_AUTO_MODE` set to `1`:

```bash
export CLAUDE_CODE_ENABLE_AUTO_MODE=1
```

Run `claude --version` to confirm that your installation is 2.1.158 or later, and check that the session is using one of those two Opus models.